**Q: A colleague told me Claude applies a project's instructions as soon as the project is imported. Mine seem to be ignored. Which is right?**

Your colleague is describing older behavior. Claude Desktop versions earlier than 1.25927.0 follow imported project instructions straight away. From 1.25927.0 on, Claude Desktop connected to Claude for Government waits for your approval. Open the imported project and you'll find a notice on its page saying the instructions came from an import. Claude doesn't follow them until you accept them, and there are two ways to do that. **Review instructions** lets you edit the text and save it, while **Use as is** accepts the instructions unchanged.